Listing profiles by enforcement status, downloading eligibility lists, and reading `enforcement_status`, `enforcement_actions` or `programs` all became available in Anthropic's `ant` command-line tool on 2026-12-07, with 2.17.0. Eligibility lists could also be listed and retrieved. The resource that gained these features now matched its generally available counterpart field for field, plus `policy_attestations`, sent no beta value unless given one, and retained its enrollment URL method. That resource is beta user profiles.